A platform engineer named Wen reviews tools before her team adopts them. A colleague has proposed a memory add-on for Claude Code, and she wants to know what it is made of and what coordinates its background jobs.

The Remember plugin includes two kinds of components. The first is a Python-based processing pipeline, which carries out extraction, summarization and consolidation: sessions are extracted and filtered, summarized by Claude Haiku into daily buffers, and consolidated into 7-day "recent" and older "archive" files. The second is a set of shell scripts for orchestration, and these have built-in locking and cooldowns. For her review, Wen can record that the processing is written in Python, the orchestration is in shell scripts, and the plugin also installs SessionStart and PostToolUse hooks that run automatically in the background.